**Someone on my team keeps calling the eval for our Claude-based support assistant a "living suite." What does that mean for the cases, concretely?**

It means the case set keeps changing after launch, in two ways. When production shows a failure mode the eval doesn't cover, you turn it into an eval case. If users discover that the assistant mishandles messages containing two separate requests, for instance, that pattern gets a case. And when items become saturated, meaning they are passed so routinely that they no longer separate the systems you compare, you harden them. The same idea extends to grading: the judge is re-calibrated when it drifts. This upkeep is worth doing regardless of what an audit of the eval found.